After a systems administrator rebuilds a virtual machine, Claude Desktop refuses its SSH host key, and `ssh` in his terminal warns that the host key has changed. He wants to clear the outdated entry properly.

The fingerprint check comes first, because something intercepting the connection also presents a new key. He reads which machine the warning names, since it can be a jump host along the way, and compares the warning's fingerprint with that machine's own. If they differ, or he can't check, he doesn't connect.

Only if they match does he remove the old entry:

1. Find `Offending <type> key in <file>:<line>` in the warning.
2. Open that file in a text editor and delete that line.
3. Run `ssh` again.

Once `ssh` accepts the key that he checked, he retries in Claude Desktop and gets Desktop's logs if it refuses the key again.